**Which exit code means "bad config, stop retrying"?**

*I've written plenty of supervisors, and I normally branch on the exit code. Which code does the Claude Code self-hosted runner return for permanent errors, so I can back off only on those?*

There isn't one. The runner doesn't set aside an exit code for errors that repeat on every start. It exits with the same code for a configuration error, such as an unsupported combination of flags, and for a failure that can clear by itself, such as the API staying unreachable through the runner's own retries.

Base the decision to wait longer on how soon the runner exited after starting. To learn why it exited, read its output for a `[runner:fatal]` or `error:` line. Claude Code self-hosted environments are in public beta on Team and Enterprise plans.